**Briefing: Tokens and Credentials in Zoom Cobrowse**

*Subject.* The rules for JWTs (JSON Web Tokens) in the Cobrowse 5-Minute Preflight Runbook, which ships with the `cobrowse-sdk` skill of the partner-built Zoom plugin in anthropics/knowledge-work-plugins.

*Where signing happens.* The runbook says to sign the JWT on the backend only. Two credentials are involved, and they are handled differently: the SDK Key is used for the SDK token context, while the SDK Secret is kept server-side.

*What the token must contain.* Required claim names have to appear exactly as specified. The runbook's example is `user_id`, which must not be swapped for a custom alias. A token with wrong claim names is rejected before session logic, so the failure occurs ahead of any session behavior.

*Who the tokens are for.* Zoom Cobrowse has two roles. The customer, `role_type=1`, starts the session, and the agent, `role_type=2`, joins it. One generic role in a demo is expected to break joining.

*How to tell a token problem from a PIN problem.* The runbook's fast decision tree separates the two. For an invalid token, it directs the developer to the JWT claim names and the signing secret. For an agent who cannot find the PIN, it names a wrong PIN source or a wrong session order as the cause to look for.